**I filtered the user analytics by group, and one engineer's last-active date jumped backwards compared with the unfiltered call. Is that a bug?**

That behavior is expected. When a request to the Claude API's List User Activity endpoint (`GET /v1/organizations/analytics/users`, for Claude Enterprise organizations with a `read:analytics` key) includes `filter[]`, only days that match the filter count toward `last_activity_date`.

With `filter[]=rbac_group_id:{id}`, the date is the last day the user was active while a member of that RBAC group. Suppose your engineer left the group partway through the requested window and kept using Claude afterwards. The filtered row shows the last active day during membership, and the unfiltered row shows the later one. This keeps the date consistent with the other metrics on the same row. The field appears only when last-activity reporting is enabled for the organization.